# How an MCP host runs tools and learns that they changed

In the Model Context Protocol (MCP), the host is the AI application, such as Claude Code or Claude Desktop. It creates one MCP client for each MCP server it connects to. A server is a program that provides context, including tools that the language model can use. This passage describes protocol version 2026-07-28.

## From the model's decision to the result

When the language model decides during a conversation to use a tool, the AI application intercepts that tool call. It routes the call to the appropriate MCP server, executes it, and returns the result to the model as part of the conversation flow. Through this loop the model can reach real-time data and perform actions in the external world.

The following Python-style pseudo-code shows the pattern:

```python
# Pseudo-code for AI application tool execution
async def handle_tool_call(conversation, tool_name, arguments):
    client = app.find_mcp_client_for_tool(tool_name)
    result = await client.call_tool(tool_name, arguments)
    conversation.add_tool_result(result.content)
```

The first line of the body finds the client for the named tool. The second awaits the call. The third adds `result.content` to the conversation.

## Messages that the server starts

Tool calls begin on the client side. MCP also supports real-time notifications, which let a server inform its clients about changes without being polled for them. They keep clients synchronized with the server and responsive to what it currently offers.

Notifications are event-driven. The server decides when to send one, based on changes in its own internal state. Only clients that have subscribed receive change notifications, and delivery is best effort. Notifications therefore do not fully replace polling, which means asking the server again for current results.